**Three questions for any container that runs Claude Code**

Which mounts can the session write to? Which tokens and credentials can it reach from inside? Where does the egress policy let outbound traffic go? These questions matter because a Claude Code session with network access can leak data Claude can read, and one with write access to the project can alter its code. They have to be answered for containers on your own infrastructure, and equally when a managed sandbox or remote execution service hosts the container on your behalf.